A restaurant owner watches the draft of a video about his new brunch menu and feels the first few seconds drag. The narration also sounds wrong for the place. He has never used editing software and would like to just say what bothers him.

With Runway Agent, saying it is how editing works. Runway Agent is the agent, powered by Claude, at the center of Runway Creative, a platform for generating and editing video, images and audio. The user tells it what change is wanted, and it revises the piece. Runway's Claude Marketplace listing gives three examples of such requests: a punchier opening, a different voiceover and a new look. The owner's two complaints match the first two. He would ask Runway Agent for a punchier opening and a different voiceover, and the agent would revise the brunch video accordingly.